A digital menu board system for cafés has a tool that pushes a new layout to a screen and grabs a capture. When the layout comes out garbled, the developer packs the capture into a thrown error so that Claude can see the damage. The Claude API rejects the result.

The cause is a limit on error results, which may hold only a string or text blocks. `ToolError`, the Anthropic TypeScript SDK's class for reporting tool failures, therefore can't carry a picture. To show the model an image of a failure, return the image from the tool's `run` function and skip the throw:

```typescript
// inside run of a betaZodTool (beta helper); capture is base64 PNG data
return [
  {
    type: "image",
    source: { type: "base64", data: capture, media_type: "image/png" }
  }
];
```

Throwing a `ToolError` still fits failures that words can describe, such as a screen that never responded.